An engineering manager asks Samir, a Claude Enterprise admin, why any team that writes code all day would be made to wait for a coding tool. Samir wants a clear case to point to.

Claude Academy's Pluto example has one. Pluto, the example organization, grants Claude Code to Engineering and Platform because writing code is their daily work. The Payments-eng group, however, waits for Claude Code until Pluto's visibility reporting is in place. The reason is Pluto's constraint, the second half of its rollout objective: no security escalation from Payments & Trust. Delaying this one grant keeps the constraint intact.

The wait covers only that surface (a surface is a place where members use Claude). Pluto gives Claude chat and Claude Cowork to every group, so Payments-eng has those meanwhile. Samir explains that daily work is one consideration and the rollout objective is the other.